The Feature Lifecycle and Deprecation policy of the Model Context Protocol (MCP) lets the Core Maintainers remove a Deprecated feature from the core specification while they prepare a release. They may do so only once the feature's minimum deprecation window has elapsed. That window is the number of months set in the deprecation SEP (Specification Enhancement Proposal), normally at least twelve, counted from the release of the revision in which the feature became Deprecated. The policy permits removal at that point without requiring it.